The scanned blueprint is sitting in Wei's storage bucket, so Claude clearly sent it. Her MCP server, however, logged only one call, and the tool that files the blueprint never ran.

In Claude's file transfers for connectors (an experimental MCP extension), the tool runs on a second call that follows the upload to storage. When storage receives an upload and the server receives no second call, check how the storage responded. It may have answered with a redirect, too late, or before it had the whole file.

For timing, storage must respond within 60 seconds after the last byte. Those seconds count toward the total time to receive the upload and respond, which is the longer of 80 seconds, or 30 seconds plus 1 second for each 4 MiB.